**Taking a rule out of the model's hands in Claude Code**

To have a rule applied without depending on the model's judgment, a user sets it up as configuration that the harness carries out. The harness is Claude Code itself, as distinct from Claude, the model that reads prompts. A hook works this way, and so do a deny rule and a managed setting. The term for instructions in this category is deterministic.